An on-call engineer at a logistics firm is paged again because the live feed of Zoom events has dropped, come back, and dropped once more. She needs a list of suspects.

The Zoom plugin for Claude, a partner-built plugin in Anthropic's knowledge-work-plugins repository, names three common causes of Zoom WebSocket disconnects and reconnect loops in its WebSockets troubleshooting guide.

The first is an expired access token, since tokens typically last about 1 hour. The second is the single-connection limit per subscription, under which a new connection may close the previous one. The third is a client with no heartbeat or keep-alive handling, meaning it does nothing with the periodic signals that keep a connection alive.

She can check each in turn: how old the token was when the connection dropped, whether anything else connects using the same subscription, and whether her client handles heartbeats at all.